**A Python helper that collects every generated file's ID**

Before the Files API can download anything an Agent Skill built, the code needs a list of IDs from the Claude Messages API response. Two type checks narrow the search in the Anthropic Python SDK: one on each item of `response.content`, and one on that item's `content`.

```python
def extract_file_ids(response):
    file_ids = []
    for item in response.content:
        if item.type == "bash_code_execution_tool_result":
            content_item = item.content
            if content_item.type == "bash_code_execution_result":
                for file in content_item.content:
                    file_ids.append(file.file_id)
    return file_ids
```

Every `file` visited by the inner loop is a `bash_code_execution_output` block, and its `file_id` is the value to keep.